Model names in a ski resort's snow-report generator all begin with `anthropic.`, because the service runs Claude on Amazon Bedrock. The engineer planning an upgrade fears two things from any automated tool: that it strips the prefix, and that it adds features her cloud platform doesn't offer.

The `migrate` subcommand of the `claude-api` Agent Skill, bundled with Claude Code, includes cloud platform detection that addresses both fears. It preserves platform-specific model ID formats, and the `anthropic.` prefix on Amazon Bedrock is one example. It also skips changes for features that are unavailable on partner-operated platforms, so it doesn't add them to her code.

She runs it like any other migration to a newer Claude model:

```text
/claude-api migrate everything under src/ to the latest Claude Opus model
```